Teams adjust false positive filtering for several typical reasons: some findings don't apply to their tech stack, some security controls exist at the infrastructure level, compliance needs call for different criteria, or their own security practices and tooling should be reflected. These correspond to four categories, called technology-specific exclusions, infrastructure assumptions, compliance requirements and development practices. They are the common customizations listed for custom filtering instructions in the Claude Code Security Reviewer GitHub Action's documentation.